**Q: I'm a product manager who ships features with a small engineering team. Is there an Anthropic course about working with AI that's aimed at people like me, or is it all for coders?**

Look at AI Fluency for Builders on Claude Academy. The course defines builders as product people, engineers and makers, so a product manager is squarely in its audience. It teaches practical skills for collaborating with AI, with the aim of increasing your impact and efficiency. It also keeps you as the owner of the full arc of the work, from the original problem to the shipped solution, and treats clear judgment and purpose as the conditions for getting real leverage from AI.